**Archived a perfectly healthy session and got `session.status_terminated`. Our failure-rate chart counted it. Doesn't "terminated" mean it crashed?**

Not necessarily. In Claude Managed Agents (beta), `session.status_terminated` says that the session ended, and there are two possible causes: an unrecoverable error, or the session being archived. Yours was the second, so a chart that counts every such event as a failure will overstate the rate.

The thread-level event needs the same care. `session.thread_status_terminated` means that a thread terminated and accepts no further input. It can follow archiving or an unrecoverable error, and an advisor thread also terminates when its consultation ends.